**Q:** My workbook has the same figures showing up on several tabs. What should be checked so the tabs stay consistent with one another?

**A:** Three cross-tab linkage checks cover this in the 3-statement-model skill, which belongs to the model-builder plugin in Anthropic's anthropics/financial-services repository. The first confirms that a value appearing on multiple tabs is linked rather than duplicated. The second verifies that the totals of supporting schedules tie to the corresponding line items on the main statements, namely the Income Statement, Balance Sheet and Cash Flow Statement. The third checks that period labels, such as FY2024A or FY2025E, align across all tabs.